The scoring rubric in the job-post-builder skill of Anthropic's small-business plugin rates each interview competency from 1 to 5. A 5, Exceptional, exceeds the bar and would be a top 10% hire for that competency. A 4, Strong, clearly meets the bar with specific and compelling evidence. A 3, Meets bar, shows adequate evidence with some gaps but nothing disqualifying. A 2, Below bar, has significant gaps and would need close management in that area. A 1, Does not meet bar, is a clear deficiency that would be a blocker for the role.